**Timeline: Tekton, from Prototype to First Place**

Tekton is a 3D reconstruction platform for historic buildings, created by Holly Tang and Austin Burgess.

**A month before the hackathon.** Tang and Burgess met at a Code with Claude event. Tang, a designer, has been helping with Burgess's startup, Pearl. She had prototyped a single reconstruction, which he would scale to work on any building.

**Planning, ahead of the build.** By Burgess's account, the pair wrote an entire PRD (product requirements document) and filled a Notion board with around 50 tickets, each covering one specific task. "It was almost like, here's the complete project end to end, and this is exactly what we want for each step," he said. He then split the build into separate workflows that ran in parallel. The team's advice to other builders follows from this: map the whole project before building any of it.

**June 13, 2026.** Anthropic held the Claude Opus 4.8 Build Day hackathon in San Francisco, a 12-hour event for founders and builders. Of more than 1,500 applicants, 310 took part, many arriving from around the world. Each had $500 in credits and a single day to get from an idea to a working demo. Tang and Burgess rendered the spire of Notre-Dame at scale, added finer detail and expanded toward the rest of the structure, but time ran out before the full cathedral was done.

**June 17, 2026.** Anthropic published an article on the winners, with Tekton in first place. Sim Francisco, by Tanmayi Priya Dasari and Tejas Prabhune, was second, and Custom Universe, by Jake Stevens and Mauricio Pereira, was third.